By mid-afternoon, Fatima's terminal holds a single Claude Code conversation that began at nine. It covers a login bug, two dead ends and a pile of pasted errors, and now she is about to ask for a refactor of the billing module in the same thread.

Long sessions accumulate noise, so the recommended habit in Claude Code is one task per conversation. At the moment she switches from "fix the login bug" to "refactor the billing module," Fatima should start fresh by running:

```text
/clear
```

She doesn't need the old chat history for project knowledge. Her `CLAUDE.md`, the markdown file of project conventions and commands that Claude reads automatically at the start of every session in that directory, carries the durable context forward into the billing work.